When Claude reviews a contract, important legal issues and risks can go unnoticed if it lacks context about the perspective to take. One remedy recorded in the Claude Cookbook guide "Retrieval augmented generation" (July 2, 2024, reflecting the Claude models then available) is to supply a specific role, for example General Counsel, by means of XML tags. The role context leads to better identification of crucial legal issues, which could save a company from significant risks. The technique is called role prompting with XML tags.